**Q: Which JSON-RPC error numbers can my MCP server use for its own custom errors without colliding with the spec?**

Use `-32000` to `-32019`. According to the MCP Events extension proposal (SEP-3415, created 2026-10-05), the MCP core specification splits the JSON-RPC implementation-defined error range in two. The block from `-32000` to `-32019` is left to implementations, and the specification never defines codes there.

The block from `-32020` to `-32099` is allocated sequentially by the specification. `HeaderMismatch` (`-32020`) sits at its start, and SEP-3415 requested the next five available codes for its own errors, `-32023` to `-32027`, which were provisional until acceptance. A number in that upper block that looks free may be allocated later.